For some account types, Claude Code keeps a local cache of the organization's feature policy settings and updates it automatically. A small companion file notes the account or API key that owns the cache, and logging out removes the pair. Under `~/.claude/`, the cache is called `policy-limits.json`, while the ownership record is `policy-limits.json.stamp.json`.